Knowing quickly that Inference hooks stopped contacting your AI security server does not require new tooling in a Claude Enterprise organization. Administrators see a message in the claude.ai notification center when the circuit breaker trips. For alerts from an existing system, such as a SIEM reading the Activity Feed, first enable the Compliance API for the organization, since nothing about the trip is recorded without it. Expect one entry per trip rather than one per affected request. The activity to match on is `inference_hooks_circuit_breaker_tripped`.